Customers on two plans, Claude Team and Claude Enterprise, could apply on June 18, 2026 for beta access to central authorization of MCP (Model Context Protocol) connectors through an identity provider. Anthropic pointed them to its Help Center to learn more. The beta was for enterprise-managed auth, which an August 24, 2026 update declared generally available.